**Python Agent SDK: `ClaudeAgentOptions` for an untrusted directory**

`ClaudeAgentOptions` in the Python Agent SDK carries `cwd` and `setting_sources` for a `query` call. With `setting_sources=["user"]`, the session skips the directory's settings, hooks, and `.mcp.json` servers. User-level hooks and MCP servers still run in that directory, and Claude can still read and act on its files.

```python
import asyncio

from claude_agent_sdk import ClaudeAgentOptions, query


async def main():
    async for message in query(
        prompt="What files are here?",
        options=ClaudeAgentOptions(
            cwd="/path/to/untrusted-project",
            # Skip the directory's settings, hooks, and .mcp.json servers
            setting_sources=["user"],
        ),
    ):
        print(message)


asyncio.run(main())
```